**Can the batch discount be stacked on everything?**

*I assumed the Batch API's 50% discount works with any Claude Platform feature. My plan is to batch our Claude Managed Agents sessions overnight. Any catch?*

That plan won't work. The Batch API combines with most of the other ways to cut cost on Claude Platform, prompt caching among them, but there are three exceptions:

- fast mode
- message threads
- Claude Managed Agents sessions

Your overnight workload falls under the third exception, so leave the batch discount out of its cost estimate. For requests that use none of these three features and can wait up to 24 hours for results, batching remains available alongside most other levers.